# Design Note: Logging What Context Editing Removes

Context editing on the Claude API (beta header `context-management-2025-06-27`) clears content on the server, while the application holds on to its full history. An application that wants to track the effect can read it from two places: an estimate beforehand and a report afterward.

**Before sending.** The token counting endpoint understands context management. In the Python SDK, `client.beta.messages.count_tokens(...)` takes `betas=["context-management-2025-06-27"]` and a `context_management={"edits": [...]}` configuration, then previews the edited prompt size. Its `input_tokens` is the post-clearing count, and `context_management.original_input_tokens` is the count with nothing cleared. A drop from 70,000 to 25,000 would be logged as the first figure minus the second.

**After the response.** Each item in `context_management.applied_edits` identifies a strategy through `type` and adds statistics:

```json
{
  "context_management": {
    "applied_edits": [
      {
        "type": "clear_thinking_20251015",
        "cleared_thinking_turns": 3,
        "cleared_input_tokens": 15000
      },
      {
        "type": "clear_tool_uses_20250919",
        "cleared_tool_uses": 8,
        "cleared_input_tokens": 50000
      }
    ]
  }
}
```

The logger should branch on `type`. Thinking block clearing (`clear_thinking_20251015`) counts turns in `cleared_thinking_turns`, whereas tool result clearing (`clear_tool_uses_20250919`) counts tool uses in `cleared_tool_uses`. Both report `cleared_input_tokens`, which makes it a natural common column.

**Streaming.** For streamed requests, the applied edits come with the final `message_delta` event, under the same `context_management.applied_edits` path. The stream handler should record its statistics when that event arrives.